**Q: I'm new to Claude Code plugins. Our machines have an old npm, and our team puts its own script in front of the `npm` command. Will plugins from npm still install?**

Check two things if you run Claude Code 2.1.354 or later. First, plugins installed from npm need npm 7 or later since that release, so an older npm has to be upgraded.

Second, your team's script is a wrapper around `npm`, and 2.1.354 set two conditions for wrappers. The wrapper has to pass on the `NODE_OPTIONS` environment variable, and it has to stay in the same folder. Both requirements concern plugins that come from npm.